# Code review: Claude file uploads on AWS and Microsoft Foundry

A pull request adds two curl calls to Claude's Upload File endpoint (`POST /v1/files`). Here is the submitted Microsoft Foundry call:

```bash
curl https://$ANTHROPIC_FOUNDRY_RESOURCE.services.ai.azure.com/anthropic/v1/files \
    -H 'Content-Type: multipart/form-data' \
    -H 'anthropic-version: 2026-10-21' \
    -H "Authorization: Bearer $ANTHROPIC_FOUNDRY_API_KEY" \
    -F 'file=@/path/to/file' \
    -F 'expires_in_seconds=600'
```

**Authentication.** The URL is right, but the credential header was copied from another platform. Anthropic's Foundry example passes the key in an `api-key` header rather than as a bearer token.

**Expiry.** A value of 600 seconds is below the minimum. `expires_in_seconds` has to lie between 3600 (one hour) and 7776000 (ninety days). Please also confirm that a short lifetime is wanted, since the bytes are permanently unavailable once the file expires. The parameter is optional and can be dropped.

Corrected version, with the shortest allowed lifetime:

```bash
curl https://$ANTHROPIC_FOUNDRY_RESOURCE.services.ai.azure.com/anthropic/v1/files \
    -H 'Content-Type: multipart/form-data' \
    -H 'anthropic-version: 2026-10-21' \
    -H "api-key: $ANTHROPIC_FOUNDRY_API_KEY" \
    -F 'file=@/path/to/file' \
    -F 'expires_in_seconds=3600'
```

The second call targets Claude Platform on AWS:

```bash
curl https://aws-external-anthropic.$AWS_REGION.api.aws/v1/files \
    -H 'Content-Type: multipart/form-data' \
    -H 'anthropic-version: 2026-10-21' \
    -H "Authorization: Bearer $ANTHROPIC_AWS_API_KEY" \
    -H "anthropic-workspace-id: $ANTHROPIC_AWS_WORKSPACE_ID" \
    -F 'file=@/path/to/file'
```

**No changes requested.** This matches Anthropic's AWS example. A bearer token is correct here, the region comes from `AWS_REGION` in the host name, and the workspace is passed in the `anthropic-workspace-id` header. The script needs three variables for AWS (region, key, workspace ID) and two for Foundry (resource, key).